**Worked example: moving the scheduled digest from the mock store to a real one**

A developer has cloned Anthropic's commerce-agents repository and wants a morning digest for her own shop. She starts with `merchant-agent/managed-agents/scheduled-digest/run_morning_digest.py` unchanged.

*First run.* With none of the session variables set, the script runs as merchant `acme-retail` and operator `scheduled-digest`, the defaults of `MERCHANT_ID` and `MERCHANT_OPERATOR`. Because `MERCHANT_TIMEZONE` is also unset, "today" is the local date on her machine. The script performs one operator-free `MerchantAgent` turn on the Messages API runtime, `merchant_agent_runtime`, asking what needs attention today. The answer concerns the retail example's mock merchant, since that is the data the script ships with.

*Swapping the backend.* To get a digest about her own store, she replaces one function, `build_demo_agent`, with a `MerchantAgent` built over her own `MerchantBackend`, the interface to the merchant's back-office systems.

*Setting the session.* She then gives `MERCHANT_ID`, `MERCHANT_OPERATOR` and `MERCHANT_TIMEZONE` the values that her digest should run as. The timezone deserves a check when the job moves off her laptop: left unset, the date comes from whichever machine executes the script.

*Finding the tests.* The tests for the digest are not in the `scheduled-digest` folder. They are in `merchant-agent/runtime-messages-api/tests/test_scheduled_digest.py`, where `run_digest` is exercised against `commerce_common.testing.FakeClient`.